Letting the application's tool go first is the Claude API's rule when one group of parallel calls contains both an Anthropic-run tool, like `web_fetch`, and a client tool, like a user-defined one. The server tool is not executed, and the response comes back immediately. Its `content` has the `server_tool_use` block and the client `tool_use` block, while the server tool's result block is absent. Code that checks for `"pause_turn"` will miss this state, because the `stop_reason` is `"tool_use"`.